Before approving a login fix, the operations lead at a catering company asks who will be disrupted. The developer is making OAuth sign-in work for an event-booking MCP server behind an MCP tunnel in Claude Enterprise, and the answer depends on the method.

With **Tunnel OAuth configuration**, a connector setting holds the URLs. It takes a new connector, so members who are connected have to connect again.

With **split metadata**, the metadata documents list one hostname for browsers and a tunnel hostname for Claude. The `issuer`, the identifier of the authorization server, changes for each application that validates it, and connected members might need to connect again.

The developer's reply has two lines: the first method certainly means reconnection for connected members, and the second affects every application that validates the `issuer` while possibly requiring reconnection too.